Yusuf limited the operations role to Claude Sonnet and Claude Haiku, so he was surprised to find a supply planner running Claude Opus. He suspected that the restriction had failed to save.

The planner turned out to be in a second group, forecasting, whose custom role grants Opus. In Claude Enterprise, model access is additive: a member who belongs to multiple groups with different custom roles gets every model that any of those roles grants, as long as the model is enabled org-wide. The narrower role doesn't cancel the broader one.

To take Opus away from the planner, Yusuf has to make sure none of her roles grants it, either by removing her from the forecasting group or by editing that role at Organization settings > Roles > select a role > Models tab. Disabling Opus at the organization level would also work, but it would remove the model for everyone.